An entry of the `data` array in the Claude API's List Workspace Members response describes one member of a Workspace. In an example 200 response, the entry looks like this:

```json
{
  "type": "workspace_member",
  "user_id": "user_01WxYzAbCdEfGhJkMnPqRsTu",
  "workspace_id": "wrkspc_01AbCdEfGhJkLmNpQrStUvWx",
  "workspace_role": "workspace_admin"
}
```

It carries `type` set to `"workspace_member"`, along with a `user_id`, a `workspace_id` and a `workspace_role`, which in this case is `workspace_admin`.